Defenders' time to react when something goes wrong has changed, and that shift, rather than any novel technique, is the case Anthropic makes for starting long security projects now. Such projects cost time and budget, and many depend on support from outside the security team. Anthropic's experience is that AI can now handle much of the work that previously held them up. This argument frames Michael Moore's December 18, 2026 article, "Seven security projects for defenders to start now," which openly says its projects are not new ideas.